# Help desk reply: "My old spreadsheet has no label, so why was it refused?"

Thanks for reporting this. Our Claude Enterprise organization checks uploads with Inference hooks. File checks are in beta. For each covered upload, Anthropic sends our AI security server a file frame, and that frame says what Anthropic learned about the file's Microsoft Purview sensitivity labels.

Your spreadsheet came back as `unreadable`. That answer means the file is a kind that can hold a label, but Anthropic could not read one from it. Our rule denies `unreadable`, and we know it catches harmless files. Old Office files with no label are refused, and so are damaged files and files with any other `unreadable` reason. Encrypted newer Office files and PDFs that need a password or key are refused as well if they have no readable label. We accepted this because a person can produce `unreadable` on purpose, for example by encrypting a document, and allowing it would let that document past the label rule.

You asked why your screenshot went through. Images and text files give a different answer, `not_applicable`, because Anthropic does not read labels from those types at all. A person can cause this answer too, for example by packing a labeled file into a ZIP file.

You also asked whether we block everything encrypted. This rule does not do that. An encrypted ZIP file normally gives `not_applicable`, and a PDF that opens without a password normally gives `found`, so neither meets the `unreadable` deny.

The rule exists to catch accidental uploads. A label is just text inside the file, and anyone able to edit the file can alter or delete it, so the rule won't stop someone determined to get around it. For that reason we never allow a file only because no label turned up, and we tested the rule on files we labeled ourselves before relying on it.